**`Error: Workspace not trusted. <folder> is your home directory` from `claude ultrareview`**

This Claude Code message means `claude ultrareview` was run in the home directory, no review started, and the exit code is 1. Running `claude` there first can't help, because trust for the home directory is never saved. Run `claude ultrareview` from a project directory instead, after running `claude` there once to accept the trust dialog. Alternatively, append `--trust-workspace` (accepted from v2.1.309), a flag meant only for code you trust.